**`tasks`: the table that outlives a reconnect (Managed Agents, Python)**

`tasks` maps a step and call ID to a running asyncio task in the Python reference tool loop for Claude Managed Agents (beta; Python 3.11+, `anthropic` 2.19.0+). It is the one table left intact on reconnect. Seen IDs, calls, states and the done flag are reset, and the full history is replayed before `update_tasks` starts or cancels anything. A prompt or tool run whose step still applies continues and is not launched twice.

```python
seen.clear()
calls.clear()
states.clear()
done = False
async for event in sessions.events.list(session.id):
    track(event)
update_tasks(group)
```